**Q: Zoom REST API plus WebSockets: what happens at runtime, in order?**

Three steps, according to Pattern 2 (REST API + WebSockets) in "Retrieve Meeting Details and Subscribe to Events," a guide in the Zoom plugin for Claude (`anthropics/knowledge-work-plugins`).

1. Call `GET /meetings/{meetingId}` to get the meeting details. The `zoom-rest-api` skill covers this step.
2. Connect to `wss://ws.zoom.us/ws?subscriptionId=...` and authenticate with a Server-to-Server (S2S) OAuth access token. This step belongs to the `zoom-websockets` skill.
3. Receive events over the WebSocket and filter them by meeting ID in your message handler.

The filtering happens in your own code because Zoom WebSocket subscriptions are account-level and deliver events for all meetings in the account.